**Asking for an endpoint and a token in a Claude Code plugin**

A plugin that talks to a team's API needs a base URL and a credential from each user. Both can be declared as string options with a `title`, a `description` and `"required": true`, and only the credential carries `"sensitive": true`, so that its input is masked and it stays out of `settings.json`. In Claude Code the two options go in the plugin manifest, `.claude-plugin/plugin.json`, under `userConfig`:

```json
"userConfig": {
  "api_url": {"type": "string", "title": "API URL", "required": true, "description": "Base URL of your team's API"},
  "api_token": {"type": "string", "title": "API token", "required": true, "description": "Token for your team's API", "sensitive": true}
}
```